# Decision guide: ask Claude Tag in a channel or in a DM?

Claude Tag acts under a different identity depending on where in Slack you message it, so the location decides what it can reach and who pays.

**Choose a channel for shared work.** Claude acts with its own service accounts there. Its reach comes from the connectors, repositories and plugins an admin applied to that channel, to its workspace, or to all of Slack, directly or through a bundle. Every person in the channel gets the same capability, whoever asks. The channel itself matters: an identical request can accomplish more in `#platform-eng` than in a general channel. Usage bills to the organization.

**Choose a one-to-one direct message (DM) for personal tasks.** A DM also suits data you would rather access under your own authenticated identity than under a shared channel credential. If you have connected a Claude account, the session runs with your claude.ai account, much as a Claude Code session on the web does. It uses your credentials and personal connectors, including MCP servers you added, and it reaches only what your own accounts can. Results carry your name, except pull requests, which the Claude GitHub App authors. Usage bills to your seat, not to the organization's service key. An Owner can turn DMs off for the whole organization.

| Your situation | Where to ask |
| :- | :- |
| The team wants last week's signups charted from a warehouse an admin connected | Channel |
| The task is yours alone and relies on an MCP server you added | DM |
| The usage should bill to the organization | Channel |